**`disableBrowserExternalNavigation` and HTML previews**

`disableBrowserExternalNavigation`, set in Claude Code's managed settings, kept inline scripts off in HTML previews for SSH and WSL sessions, and it also limited the Browser pane to localhost. It became relevant when Claude Desktop v4.23118.0 (2026-11-05) changed those previews in third-party deployments to run a page's inline scripts. If the managed settings file is new, add this entry to keep Desktop's policy:

```
parentSettingsBehavior: "merge"
```